The backend of a museum audio guide asks Claude for a short welcome text as soon as it boots, then answers visitors' questions all day. Its Java developer sees the visitor questions in the traces but never the boot-time request. The tracing setup lives in a startup hook that runs after the welcome text is fetched.

Order is the thing to fix. The Anthropic Java SDK supports OpenTelemetry tracing, which records work as spans, and a tracer provider is the object that creates those spans and hands them to an exporter. That provider must be registered before the first call that should be traced, so registration moves ahead of the welcome request:

```java
var tracerProvider = SdkTracerProvider.builder()
    .addSpanProcessor(SimpleSpanProcessor.create(LoggingSpanExporter.create()))
    .build();
OpenTelemetrySdk.builder()
    .setTracerProvider(tracerProvider)
    .setPropagators(ContextPropagators.create(W3CTraceContextPropagator.getInstance()))
    .buildAndRegisterGlobal();

var client = AnthropicOkHttpClient.fromEnv();
// welcome-text call goes here, after registration
```

This particular provider prints each span to the console.